A QA tester has a screenshot of a broken checkout page and a PDF of the intended design. Describing both in words to Claude takes several paragraphs and still misses details.

The **Code** tab of Claude Desktop (Claude Code) accepts attachments. She can add images, PDFs, and other files from the **+** button beside the prompt box, or drag and drop them straight into the prompt. Bug screenshots, design mockups, and reference documents all suit this.

One exception applies if she works in a WSL session. Should the **+** menu offer **Add image** in place of **Add files or photos**, only images can be attached. The screenshot goes in that way, and any other file from the session's folder, such as the PDF, reaches Claude through an @mention: `@` followed by its filename.